The backend of an escape room clue writer lives on Azure and calls Claude in Microsoft Foundry. The owner would like the model to do its work inside the United States, and the developer is hunting for a per-call switch.

The first-party Claude API has one, the `inference_geo` request parameter, which keeps inference on US-based infrastructure when set to `"us"` on Claude 4.6 and later models. On Claude in Microsoft Foundry, however, `inference_geo` is not applicable, so adding it to the clue writer's requests is the wrong route.

Foundry handles the goal through the deployment. A deployment hosted on Azure can use the US Data Zone Standard deployment type, which keeps inference within the United States. The developer should use that deployment type for the clue writer's Claude deployment and leave `inference_geo` out of the request code.